The check-in server at a climbing gym slows down most evenings. The owner's part-time developer wants a helper that can look at the machine's health and also make a newly installed utility reachable by name.

System tasks like these are common patterns for Claude's bash tool (`bash_20250124`), where Claude requests shell commands and the developer's application runs them. Three examples map onto the problem:

- Disk and memory usage: `df -h && free -m`
- Running Python processes: `ps aux | grep python`
- A directory added to the path: `export PATH=$PATH:/new/path && echo $PATH`

The `export` carries over to later commands because the application keeps one bash process alive across tool calls. Every command counts as untrusted input: the session should run isolated as the least-privileged user able to do the work, with commands checked against an allowlist and logged.